**Why a notebook's diff can be empty in Claude Code**

A notebook under `nbstripout` may show up in a Claude Code diff with nothing displayed. The same holds for any file altered by git filters that belong to the repository itself. This happens in sandboxed sessions, cloud sessions and Remote Control sessions, and it results from a change to diff views made in Claude Code 2.1.348.